A setup script for Claude Managed Agents (beta) may hold an `env_...` ID from an earlier run and need the environment object behind it, meaning the named configuration that sessions are started against. In Java, passing that ID to `client.beta().environments().retrieve(...)` fetches that one environment. When no ID is at hand and the question is which environments exist, the Anthropic Java SDK answers it with `client.beta().environments().list()`.

```java
// One known environment
var env = client.beta().environments().retrieve(environment.id());

// The available environments
var environments = client.beta().environments().list();
```